"Why do some requests show up with no team information at all?" asks a developer at a craft brewery cooperative, who has set an alarm to fire each time it happens. The alarm rings on every endpoint test.

The requests are Inference hooks frames, sent by Anthropic to a Claude Enterprise organization's AI security server for an allow or deny verdict. Group membership travels in `actor.groups`. That field is null or absent on every request whose `actor.id` is null, such as a connection test and many requests from Claude Tag. It is also null or absent when Anthropic can't look up the groups.

These requests are normal traffic, so the developer drops the alarm. In each case the groups are unknown, which differs from an empty list (a user in no groups), and the server applies a default policy for it.